# Admin reference note: which Claude Cowork features have their own setting

An owner of a Claude Team or Enterprise organization finds that some Claude Cowork features have a dedicated switch and others have none.

**Features with dedicated settings**

"Automatically approve" mode, or auto mode, has two settings, both in **Organization settings > Capabilities**. They are named **Allow "Automatically approve" mode** and **Start new tasks in "Automatically approve" mode**.

Approvals for connector tools are configured elsewhere. **Allow "Always allow" for connector tools** is in **Organization settings > Cowork**, under **Permissions**. It is off by default, and it governs whether members can skip per-task approval for connector tools that can write.

**Features without a separate setting**

Plugins come with Cowork and share its admin toggle, **Enable for your organization**, in **Organization settings > Cowork**. No additional setting manages plugin access within Cowork. Choosing which individual plugins members see is the job of plugin marketplaces, which owners can create.

Projects, the workspaces that group tasks with their own files, links, instructions, and memory, are open to every Cowork user. They have no admin controls of their own, so owners currently can't limit project creation for the organization.

**A feature tied to the new Claude experience**

Computer use, which is in beta, doesn't work on these plans in tasks started with the "Cowork" option. It works in the new Claude experience, which combines chat and Cowork, after an owner turns computer use on. Team and Enterprise organizations have that experience where **Chat and Cowork unified** is turned on. Computer use is reaching organizations gradually, so a given organization may not have it yet.